A person reading an MCP tool's result should see display names followed by their IDs in parentheses, timestamps converted to readable form, and related details grouped together under headers and lists, with verbose metadata left out. Those are the instructions that the Node/TypeScript guide in Anthropic's mcp-builder skill (anthropics/skills, for projects already on v1 of `@modelcontextprotocol/sdk`) attaches to its Markdown response format.